**Code review: a Python stream handler for Claude Managed Agents (beta)**

The pull request adds this loop, written with the Anthropic Python SDK. Here `client` is an `Anthropic()` client and `session` is a session, meaning a running agent instance, created earlier.

```python
with client.beta.sessions.events.stream(session.id) as stream:
    client.beta.sessions.events.send(
        session.id,
        events=[
            {
                "type": "user.message",
                "content": [{"type": "text", "text": "Write and run a hello-world script"}],
            },
        ],
    )
    for event in stream:
        match event.type:
            case "agent.message":
                for block in event.content:
                    if block.type == "text":
                        print(block.text, end="")
```

**Comment 1: add a case for completion.** The loop never checks whether the agent has finished. Claude Managed Agents signals that with `session.status_idle`, which the agent emits when no work remains. Handle it and leave the loop:

```python
            case "session.status_idle":
                print("\n\nAgent finished.")
                break
```

**Comment 2: show tool activity.** The service streams events so that an application gets live updates as the agent works, and this handler drops the tool events. Printing them lets the user follow along:

```python
            case "agent.tool_use":
                print(f"\n[Using tool: {event.name}]")
```

**Comment 3: no local tool execution is needed for this request.** The author asked whether the handler should run the bash commands. It should not. In the agent loop, Claude picks tools based on the user's message, and file writes and bash commands execute in the session's sandbox.

**Comment 4: the ordering is correct.** The stream opens first and the user message is sent afterward. That user event starts the full sequence: sandbox provisioning, the agent loop, tool runs, event streaming and finally the idle state.